"We never turned on auto mode, so the agent has to ask before it touches the network." That is how Tomás, an engineering manager at a travel startup, justifies leaving outbound traffic open on the machines that run his team's coding sessions.

The reasoning doesn't hold for Claude Code self-hosted environments, the public beta on Team and Enterprise plans that runs cloud sessions on your own runners. The default pre-approved tool set already includes `Bash`, so shell egress runs without a prompt even when auto mode isn't in use. Default-deny egress is therefore needed regardless of permission mode.

Tomás should limit outbound traffic from runner and session containers to the required hosts, his git host, and the internal services sessions need. Behind a self-hosted Agent Proxy, the runner egress rule replaces that list. He must apply the limit at his own network boundary, because the product can't enforce it.